**With `permission_policy: {type: "auto"}` on a Claude Managed Agents agent, I never have to approve anything, right?**

That's a misreading of the name. Under the `auto` policy a tool call can still pause and wait for your approval, so the loop that reads the session's event stream has to answer it. In the Ruby SDK, a paused call arrives as a tool-use event whose `evaluated_permission` is `:ask`, and you reply with a `user.tool_confirmation` event:

```ruby
stream = client.beta.sessions.events.stream_events(session.id)

stream.each do |event|
  case event.type
  in :"agent.tool_use" | :"agent.mcp_tool_use"
    if event.evaluated_permission == :ask
      client.beta.sessions.events.send_(
        session.id,
        events: [{
          type: "user.tool_confirmation",
          tool_use_id: event.id,
          result: approve(event) ? "allow" : "deny"
        }]
      )
    end
  else
    # handle other event types
  end
end
```

You write `approve` yourself: it asks a person or applies your own rule, and it denies when the run is unattended.